**Allow for this task** was an approval option added to the Microsoft 365 connector in Claude for Government release 2026.12.16.1. It appeared in Chat and Cowork outside Auto mode, on Claude Desktop 19.28495.0 or later. Picking it let Claude take the same kind of action, such as deleting files, for the rest of the task without asking again. Claude still asked each time before sending email or Teams messages, or changing calendar events or automatic replies.